Users of a makeup-lesson web app tell its developer, Aisha, that they want to see themselves the way they would in a bathroom mirror. She also wants a toggle button that shows whether the flip is currently on. The Zoom Video SDK for Web covers both, as shown in the video-rendering guide of the Zoom plugin for Claude. Calling `await stream.mirrorVideo(true)` mirrors the user's own video, which the guide calls selfie mode, and `stream.isVideoMirrored()` returns the current mirror state.

```javascript
// Mirror your own video (selfie mode)
await stream.mirrorVideo(true);

// Check current mirror state
const isMirrored = stream.isVideoMirrored();
```

Aisha can read `isMirrored` to label her button. The `stream` object is the media stream obtained from `client.getMediaStream()` after joining a session.